`read_only` is `true` on a Claude Tag Bundle credential when Claude can't use that credential because of its state in claude.ai. Two states have this effect: the credential is waiting for approval, or it isn't enabled. In either case the Claude Tag API (beta, Claude Enterprise organizations only) can still read the credential, while an update or delete returns `400` with `credential_read_only`.